A site reliability lead was browsing Anthropic's anthropics/oncall-kit repository on GitHub before a team meeting and opened a file describing a deploy outage. She wondered whether it recorded a real failure that she could cite as a case study.

It does not. The file, `test-fixtures/corpus/threads/INC-2037.md`, is an invented incident thread, and its heading says so:

```
# INC-2037 — 2026-06-01 (FICTIONAL — test fixture)
```

The incident, the engineer Kai Chen and every detail are made up. The file reads like a short chat log. A bot posts a `deploy-error-rate` alert, the engineer makes a first guess (a flaky canary), lists investigation steps, names a root cause, describes a fix (rollback and a repaired pipeline gate), and resolves the incident at +44m with metrics back to baseline. She can show it as an example of how an incident thread runs from alert to resolution, but not as evidence of a real outage.